**I was taught that I have to resend the entire chat history on every Claude API call. My Ruby app's requests keep growing. Is that still the only way?**

It isn't. The Anthropic Ruby SDK has message threads, a beta feature that keeps the conversation on the server. Each request then carries only the new messages, and the whole history stays out of it.

You create one with `client.beta.messages.thread`, which accepts the same params as `client.beta.messages.create`:

```ruby
thread = client.beta.messages.thread(
  model: "claude-sonnet-5-6",
  max_tokens: 1024
)
```

Creating the thread makes no request. Nothing is sent until the first turn, which you start with `thread.send_message`.